**Q: How are the docs laid out in the Zoom plugin's Windows Video SDK skill?**

The `video-sdk/windows` skill in the partner-built Zoom plugin (anthropics/knowledge-work-plugins) sorts its Zoom Video SDK for Windows documentation into four folders.

- `concepts/` explains the architecture pattern, the 5-level singleton hierarchy, and Canvas versus raw data rendering.
- `examples/` holds working code for session join, video rendering, screen share subscription, YUV420 video capture, PCM audio capture, virtual camera and virtual mic, cloud recording, the command channel and transcription. Its `dotnet-winforms/` subfolder covers Win32, WinForms and WPF integration with C++/CLI wrapper patterns.
- `troubleshooting/` covers the Windows message loop, build errors and common issues.
- `references/` documents the API hierarchy and error codes, all 80+ delegate callback methods, and the official samples.